Two browser tabs are required before asking Claude to prep the next day's meetings: one with Google Calendar displaying tomorrow, and a second with Gmail. You must be signed in to each of them. With that in place, Claude moves back and forth between calendar and inbox, cross-referencing attendees, threads, and meeting details. The product doing this navigation is the Claude in Chrome browser extension.